**`Bash(git push *)` rules with `/ship` and `/steward`**

`Bash(git push *)` affects these Claude Code commands differently as a deny rule and as a rule that asks. A watch is Claude's ongoing work on your pull request.

- **Deny rule**: `/ship` leaves its commit and push steps to you, and no watch starts.
- **Rule that asks**, on `Bash(git push *)` or `Bash(git *)`: `/ship` can still make its own commit and push without that prompt. During a watch the rule applies, including in auto mode, and the watch waits for your answer when the rule prompts you.